Before any add-on reaches the engineers at his company, Tomás, who runs internal tooling, asks one question: has anyone confirmed who built it? A developer has requested Qodo Standards, a plugin in the Claude marketplace for Qodo rules discovery and standards administration, and Tomás needs his answer before approving.

He finds it in the developer tier field of the listing. For Qodo Standards that field reads Verified. The marketplace explains the label this way: "Verified plugins come from developers whose identity Anthropic has verified." The statement is about the developer's identity, and Anthropic is the party that did the verifying. Tomás can therefore record that Qodo Standards comes from a developer whose identity Anthropic has confirmed, and he can follow the listing's "Learn more" link for further detail on the tier.